**Briefing: the `IZoomVideoSDK` root object in the Zoom Video SDK for Linux**

**Background.** Anthropic's knowledge-work-plugins repository has a partner-built folder containing the Zoom plugin. Its video-sdk skill characterizes the Zoom Video SDK for Linux as a hierarchical singleton pattern and calls an understanding of that hierarchy the key to navigating the entire SDK. The singleton at the top is `IZoomVideoSDK`.

**Configuration.** The plugin's example prepares a `ZoomVideoSDKInitParams` before initializing. It sets `domain = "https://zoom.us"` and `enableLog = true`, and it supplies a `logFilePrefix` of `"bot"`. Three separate fields cover raw data memory: `videoRawDataMemoryMode`, `shareRawDataMemoryMode` and `audioRawDataMemoryMode`. All three receive the same value in the example, `ZoomVideoSDKRawDataMemoryModeHeap`.

**Methods used while running.** Event callbacks are registered through the pair `addListener()` and `removeListener()`. A call to `isInSession()` checks whether the client is in a session at that moment. Two kinds of getter lead to the next level of the hierarchy: `getSessionInfo()` opens the session, and the `get*Helper()` family opens the feature helpers.

**Shutdown.** Three calls end the example, in this order, with `video_sdk_obj` pointing to the singleton:

```cpp
video_sdk_obj->leaveSession(false);
video_sdk_obj->cleanup();
DestroyZoomVideoSDKObj();
```

The first has the signature `leaveSession(bool endSession)`. It leaves the session, and the host can end the session for all with it. The second, `cleanup()`, releases SDK resources. `DestroyZoomVideoSDKObj()` comes last and is called as a standalone function, without the object pointer.